A private equity associate doubts that a model's test scores say anything about her actual job, which is building workbooks and reviewing decks. Anthropic's internal Real-World Finance evaluation is built around that kind of work. It measures Claude on about 50 investment and financial analysis use cases that involve generating and reviewing spreadsheets, slide decks and word documents. The tasks are ones analysts commonly perform in investment banking, private equity, public investing and corporate finance. The evaluation tests a combination of code execution and tool use agentic harnesses. Scoring combines rubrics and preferences, and these gauge finance domain knowledge, task completeness and accuracy, and presentation quality. Because the evaluation is internal, the results it produces are Anthropic's own measurements.